While the volunteer coordinator at a film festival is away, the daily screening-reminder agent starts sending outdated times. The festival's administrator wants to correct the schedule, trigger one run by hand, and be done. The coordinator created the job on the festival's self-hosted Claude Managed Agents server.

Permissions on a scheduled deployment, the server's way of running an agent at set times, are split in two. Only the creator can update it, unpause it, or run it manually. An administrator can read, pause, or archive anyone's scheduled deployment.

So the administrator can inspect the job and pause it to halt the wrong reminders, but can't edit it or start a manual run. Pausing deserves a moment's thought, because only the coordinator can unpause it afterward.